**Q: I run a vector search and a BM25 search for my RAG app. I figured I'd append one result list to the other and be done. Any problem with that?**

Yes: concatenating the lists isn't enough. Semantic search with vector embeddings and lexical search with BM25 each use a different scoring system, so their results need to be normalized before they can be combined fairly.

The multi-index RAG (retrieval-augmented generation) pipeline in Claude Academy's Building with the Claude API course handles this with reciprocal rank fusion (RRF). RRF looks at the rank that each text chunk earned in each list, turns those ranks into one combined score per chunk, and sorts by that score. Both search methods then contribute to the final order through their rankings.